# How to Take Part in the Skills Over MCP Working Group

The Skills Over MCP Working Group is the Model Context Protocol (MCP) group that defines how agent skills are discovered, distributed and consumed through MCP. Agent skills are rich, structured instructions for agent workflows. These steps lead to the group's regular meeting.

**1. Reserve an hour on Tuesdays.** The group holds one recurring meeting, called the Working Session. It takes place weekly on Tuesdays, runs for 60 minutes and is open to all participants. The hour goes to technical discussion, pattern evaluation and proposal review.

**2. Look up the meeting.** Sessions are published at meet.modelcontextprotocol.io.

**3. Confirm the start time each week.** The default start is 9:00 AM Pacific. That time can change, because a session is occasionally scheduled earlier to better accommodate time zones outside the US. Check the published listing before you rely on a recurring calendar entry.

**4. Read the agenda.** MCP meeting policy calls for agendas to be posted in advance, and this group follows it. Reading the agenda shows you what a session will cover before you attend.

**5. Find the chat channel.** On Discord, the group's channel is `#skills-over-mcp-wg`.

| Item | Detail |
| - | - |
| Meeting | Working Session |
| Day and length | Tuesdays, 60 minutes |
| Default start | 9:00 AM Pacific, occasionally earlier |
| Listing | meet.modelcontextprotocol.io |
| Discord | `#skills-over-mcp-wg` |